**`left_click_drag`, `left_mouse_down` and `left_mouse_up`**

`left_click_drag` is the single-call drag member of `browser_toolset_20260801`, the Claude API's browser use toolset that your application executes. It takes `from` and `target`, both of type `CoordinateTarget` (a coordinate), presses at `from`, drags to `target` and releases. `left_mouse_down` and `left_mouse_up` split the gesture for a custom drag: the first presses and holds the left button at a coordinate, and the second releases it at a coordinate. Each of those two takes a `CoordinateTarget` in `target`. All three accept an optional `tab_id`.